Someone who wants to reach Delinea Secret Server or the Delinea Platform while working in Claude can look to the plugins in the Claude marketplace. One listing there covers both products and opens its description with the words "Work with Delinea Secret Server and the Delinea Platform from Claude". That plugin is listed under the name Delinea Secret Server, at claude.com/marketplace/plugins/delinea-secret-server.